The rollout checklist for a landscaping company's crew-scheduling assistant ends at "startup log looks healthy," and the developer suspects that's one step short. It is. For a Claude Enterprise MCP tunnel, the `relay authenticated` lines in the `tunnel-client` log don't prove a current connection or a correct domain and certificate. Once the scheduling MCP server has a connector, the tunnel gets tested with a real tool call.

The test involves a member of the organization, say an office coordinator. She finds the connector in her connector settings in claude.ai and clicks **Connect** to sign in. Then she asks Claude to use one of the connector's tools, for example to list tomorrow's crews. Within 2 minutes of that call, the developer searches the `mcp-proxy` log for `request completed` to see the result. A research preview tunnel supports this procedure only on release 3.0.0 or later.